**Access from Caribbean countries**

Residents of Jamaica, Haiti, Barbados, Grenada and the Bahamas live in places where Anthropic's assistant is offered. So do people in Trinidad and Tobago, Saint Lucia, Saint Kitts and Nevis, Saint Vincent and the Grenadines, and Antigua and Barbuda. Dominica and the Dominican Republic are separate entries, and both are covered. The Claude Help Center article "Where can I access Claude?" names each of these as a location with access to Claude.